**Reversing a decision to retire an MCP feature**

Ingrid contributes to an open-source Model Context Protocol (MCP) client. A capability that her project uses was slated for retirement because few people had adopted it, but several large projects have picked it up since. She wants the decision reversed.

The MCP feature lifecycle policy allows a Deprecated feature to be restored to Active. Ingrid needs a Specification Enhancement Proposal (SEP) that supersedes the deprecation SEP and documents the changed circumstances, in her case the new adoption. Restoration follows the same approval path as deprecation.

Time already spent as Deprecated does not carry over. If the restored feature is deprecated again later, the minimum deprecation window, meaning the months that it must remain Deprecated, is measured afresh from the revision in which the new deprecation takes effect.